**I've always started Claude's reply for it by ending `messages` with a partial assistant turn. After moving to a Claude 4.6 model I get a 400. Did I break something?**

The technique itself is what's being rejected. It is called prefill, and Claude 4.6 and later models don't support it. Neither does Claude Mythos Preview. If the last message of your Claude API request is a prefilled assistant message, these models return a 400 `invalid_request_error`:

```json
{
  "type": "error",
  "error": {
    "type": "invalid_request_error",
    "message": "This model does not support assistant message prefill. The conversation must end with a user message."
  }
}
```

Remove the trailing assistant message so that a user message comes last. To shape the output, turn to structured outputs on models that support it, system prompt instructions, or `output_config.format`.